A `BetaManagedAgentsAgentToolset20260401Params` object holds two kinds of settings for a Claude Managed Agents (beta) agent in C#. `DefaultConfig` sets the permission policy, here `auto`, under which a tool call can pause for the developer's approval. `Configs` adjusts individual tools, here turning off web fetch and web search. Enable those two tools only for jobs that need the web.

```csharp
var toolset = new BetaManagedAgentsAgentToolset20260401Params
{
    DefaultConfig = new() { PermissionPolicy = new BetaManagedAgentsAutoPolicy() },
    Configs =
    [
        new BetaManagedAgentsWebFetchToolConfigParams { Enabled = false },
        new BetaManagedAgentsWebSearchToolConfigParams { Enabled = false },
    ],
};
```